An oral historian's assistant, Kwame, has saved sound captured from a video call into a file. His audio editor asks him to describe the data before opening it: how it is encoded, how many samples per second, how many bits and how many channels.

The capture came from a bot built on the Zoom Meeting SDK for Linux. The Meeting SDK Linux reference in the Zoom plugin, a partner-built plugin in anthropics/knowledge-work-plugins, gives the raw audio format as follows:

- Format: PCM (raw)
- Sample rate: 32000 Hz
- Bit depth: 16-bit
- Channels: mono or stereo

Kwame can therefore enter raw PCM, 32000 Hz and 16-bit directly. The channel count is the one setting with two possibilities, because the reference allows either mono or stereo, so he has to find out which one his capture holds.